A technical program manager has "new MCP spec, December 2026" on his integration calendar and has booked engineers to adopt it before the year ends.

That date is the one SEP-3398 proposes to change. This Model Context Protocol (MCP) process proposal, created 2026-09-17 and accepted 2026-10-14, proposes moving the specification release previously targeted for December 2026 to March 30, 2027, the last Tuesday of that month. The date is subject to confirmation in the transition calendar that the first release managers publish, so he should treat it as provisional until he has checked there. The proposal gives July 28, 2026 as the date of the last specification release before it. The first cycle under the new process does not start planning afresh; it uses the planning completed in August 2026.